**Pretty sure Sonnet models default to medium effort. Same for Claude Sonnet 5 in Claude Code?**

That default belongs to a different version. Claude Sonnet 5.6 defaults to `medium` on the Claude API, but for Claude Sonnet 5 the `effort` parameter defaults to `high`, on the Claude API and in Claude Code alike.

Effort is the setting that steers adaptive thinking, the mode in which Claude Sonnet 5 decides how much to think. You are not tied to the default, since you can choose a level for each workload. A product with several kinds of task can make that choice separately for each one instead of running everything at `high`.